To get a web service, a static site or a cron job created and deployed on Render from a natural-language request, an AI app or agent has a creation tool for each: `create_web_service`, `create_static_site` and `create_cron_job`. Related tools include `update_static_site` and `update_cron_job`, along with `list_services` and `get_service`. All seven come from Render's official MCP server, the Render connector in the Claude marketplace.